**Faking an issue tracker in a Claude Code plugin eval**

Suppose a plugin files issues through an MCP server called `tracker`, and you want `claude plugin eval` (Claude Code v2.1.269 or later) to test it without the real tracker. One mock file can validate the `title` and `priority` that Claude sends and echo the title back as the tool's reply:

```markdown
---
expect:
  title: string
  priority: [low, medium, high]
---

Created issue #4821: {{input.title}}
```

Since the tool is `create_issue`, the file is saved as `evals/mocks/tracker/create_issue.md`.